Credential keys in a Claude Managed Agents (beta) vault are immutable. The key is `mcp_server_url` on an MCP credential and `secret_name` on an environment variable credential, and neither can be edited after creation. To use a different server URL or variable name, archive the existing credential and create a new one. The vault, which collects the credentials associated with an end user, also has a size limit: a maximum of 20 credentials.